How did an Anthropic plugin marketplace's latest synchronization turn out? The answer is `success`, `in_progress`, or one of four failures: `failed_auth`, `failed_content`, `failed_limits` and `failed_transient`. Before the first attempt the answer is null, and it stays null for a `manual` marketplace, whose Plugins arrive by upload. Terraform users find this result in `sync_status` on the Anthropic provider's `anthropic_beta_plugin_marketplace` data source.

```hcl
data "anthropic_beta_plugin_marketplace" "repo" {
  marketplace_id = "marketplace_..."
}

output "latest_sync" {
  value = data.anthropic_beta_plugin_marketplace.repo.sync_status
}
```